In `/eval-builder`, the public beta Claude Code command that evaluates `/code-review`, important comments on healthy pull requests (those with no known bug) can be labeled as real bugs. To do so, ask Claude to list them. Noise, the average comment count on healthy pull requests, needs a follow-up when it drops after a `REVIEW.md` change: ask Claude which comments disappeared, because some may have been real bugs.